Claude Platform on AWS and Amazon Bedrock both offer Claude Opus 4.6, yet each expects its own model ID. Claude Platform on AWS takes `claude-opus-4-6`. Amazon Bedrock's `bedrock-runtime` endpoint, which provides the InvokeModel and Converse APIs, takes the Bedrock-style ID `global.anthropic.claude-opus-4-6-v1`. The shorter ID is also the one used by the Claude API, Microsoft Foundry, and both the Google managed and Anthropic managed versions of Claude Models on Google Cloud.